# Code Review Checklist: Zoom Windows Meeting SDK Pointers and Performance

The Zoom plugin in Anthropic's knowledge-work-plugins repository sets out four practical rules in its Windows Meeting SDK singleton-hierarchy guide. Each one can be checked when reviewing code that uses controllers, the feature objects obtained from `IMeetingService`.

**1. Is a controller cached before the join?** Outside a meeting, controllers return `nullptr`. A pointer fetched before `meetingService->Join(joinParam)` might therefore be null when it is used. The correct order is to join, wait for the `MEETING_STATUS_INMEETING` callback, fetch, and test:

```cpp
meetingService->Join(joinParam);
// ... wait for MEETING_STATUS_INMEETING callback ...
IMeetingAudioController* audioCtrl = meetingService->GetMeetingAudioController();
if (audioCtrl) {
    audioCtrl->MuteAudio(0, true);
}
```

**2. Is an old pointer reused across a state change?** Pointers obtained earlier may be invalid once the client joins or leaves a meeting, so the getters should be called again afterward.

**3. Is a host-only helper used without a null check?** Some helpers are available only to hosts. The `IBOCreator` returned by `GetBOCreatorHelper()` on the `IMeetingBOController` is valid for hosts alone, so calls such as `CreateBreakoutRoom(L"Room 1")` or `AssignUserToBO(strUserID, strBOID)` belong inside `if (creator)`.

**4. Are repeated calls left unbatched?** Level 4 helpers were built for performance, and the guide recommends batching where possible. Ten rooms made with ten `creator->CreateBreakoutRoom(roomNames[i])` calls in a loop is the slow version. The fast version adds the ten names to an `IBatchCreateBOHelper` transaction and commits them as one batch call.